**Hello! Comparing our EFS roles against what they seem to do, a few permissions look idle. Leftovers from an old version that we can trim?**

They are forward-looking grants, not leftovers. The Enterprise Frontier Safeguards (EFS) CloudFormation template for a customer-held Amazon S3 bucket includes statements that Anthropic did not use when the file was written, so that using them later requires no stack update. Examples are:

- `ListUnfinishedMultipartUploads` on the maintenance role, which allows `s3:ListBucketMultipartUploads` on the bucket
- `ReadInventoryManifests` on the verify role
- `ListInventoryReports` on the verify role

`ReadBucketTags`, `ReadIntelligentTieringConfiguration` and `DescribeBucketKey` belong to the same group. Leave all of them in place: the file is deployed as it is, and the roles and their policies are not to be edited after deploying.